When a Claude app under evaluation writes a slide deck or a Word document, reviewers using the claude-api skill's full viewer get no preview of it, only something to download. Files over roughly 2 MB are also left out of `report.html` and remain download links, whereas smaller ones are embedded in the page. The first outcome depends on type: a pptx or docx is recorded with the `file` kind, which `build-report.mjs` presents as a download chip.